A vulnerability that touches several Model Context Protocol (MCP) SDKs results in advisories that come out together rather than one at a time. That joint release is arranged by the maintainers who received the report, who also coordinate the fix and involve the specification maintainers whenever the specification holds the root cause. For the CVE, the identifier given to a vulnerability, the assigning body is GitHub's CNA (CVE Numbering Authority).